**Decision guide: one record or several, and when a close counts**

The `ncr-writeup` skill in Claude for Manufacturing has fixed rules for when a nonconformance report (NCR) and its related records are split, combined, overwritten or closed. The Quality Register mentioned below is the site's dashboard of NCRs, with one row per NCR keyed `<site>_<ncr_ref>`.

**Does one part have several defects?**
Write a single NCR with multiple findings. Several NCRs are written only if the customer's template requires it.

**Did suspect parts ship to more than one customer?**
Each customer gets its own containment and its own notification. These are never merged.

**Has this NCR been written up before?**
The second run overwrites the existing register row by key, under the rule "One NCR, one row." The 8D fields that the `root-cause-capa` skill already wrote on that row are kept.

**Has the user asked to close an NCR, for example "close NCR-2026-0141"?**
Closing is the user's decision, and the outcome depends on two checks.

- *The NCR has no register row.* The skill says that it is not in the register and closes nothing. The register knows only those NCRs that were run through the plugin.
- *The `Artifact` or `ArtifactData` tools are unavailable.* The close request is not recorded, and the reply says so.

**Are those tools missing during an ordinary write-up?**
The NCR itself is unaffected. The skill offers the Quality page in the conversation, showing this NCR only, with the line "The Quality Register was not updated."